To stop mix-ups between charts, a developer at a dental practice software company plans to generate a reply format per visit, pinning the patient's name as a fixed value and matching the record number with a regular expression.

That design breaks the condition attached to Claude structured outputs' eligibility for HIPAA readiness: protected health information (PHI) must not be included in JSON schema definitions. This covers property names, `enum` values, `const` values, and `pattern` regular expressions. The API compiles schemas into grammars cached separately from message content, and those cached schemas don't receive the same PHI protections as prompts and responses.

A generic schema in `output_config.format`, with plain string fields such as `patient_name` and `record_number`, avoids the problem. The actual name and number then appear only in the prompt and Claude's response, where HIPAA safeguards protect them.